Ben imported his memories from another AI assistant into Claude and noticed a pattern. Claude kept his job as a logistics coordinator and his spreadsheet habits, but his dog's name and favorite hiking trails didn't show up.

This follows from how Claude's memory is designed. It focuses on work-related topics to make Claude a more effective collaborator, and as a result Claude may not retain imported personal details unrelated to work.

If Ben wants a particular detail remembered, he can add it himself. On the legacy memory experience, he goes to Settings > Your Claude and selects "Open" or "Manage" next to Claude's memory (or Settings > Capabilities > "View and manage memory" in the older layout) and adds the information as an edit.